**Agent view (`claude agents`) improvements in Claude Code 2.1.205**

`claude agents` is Claude Code's agent view, and version 2.1.205 (July 8, 2026) improved it in two ways. Sessions that edit, merge, comment on or push to an existing pull request (PR) began linking that PR. Rows started showing a colored state word and a classifier-written headline instead of raw tool call text, and the peek opened with full status, including the exact ask for blocked sessions.